A platform lead named Olu already has a routine for Claude Code plugins across his retailer's build servers and laptops. Now colleagues want add-ons that run code inside Claude Code, and he has started sketching a separate approval system for them.

He can reuse what he has. These add-ons are mods, and a mod is a plugin, so the ways an organization manages Claude Code plugins also apply to a plugin that holds a mod. That includes auditing which plugins load across the fleet, setting update policy to decide when a reviewed plugin can update, seeding containers and CI, and hosting a marketplace of mods that users may install.

If Olu deploys managed settings that allow only the organization's mods, built on the `allowManagedModsOnly` option, and also wants to limit which marketplaces users can add, he combines that file with his marketplace restrictions.